**Q: I've been hunting around my Google Cloud project for a place to create user profiles for Claude. We use the Google managed offering. Am I blind?**

You're looking on the wrong platform. For Claude Models on Google Cloud (Google managed), user profiles (one per end customer, used to attribute requests) are created in an Anthropic organization elsewhere. The default is an organization on the Claude API. The alternative is an organization on Claude Platform on AWS, though profiles there don't always report restrictions or bans.

If you already serve end customers on the Claude API, create the profiles in the organization that serves them, not in a new one. That organization's credentials only manage profiles. Your requests to Claude continue to use your Google Cloud credentials.